A developer who wants to see a Java service's Claude API calls in an observability platform needs trace data for each request. The Anthropic Java SDK supplies that data as spans, emitting one per request it sends, provided that the application has registered a tracer provider. The standard behind this behavior is OpenTelemetry, so the provider to register is an OpenTelemetry tracer provider.